# How to turn Claude Tag's automatic replies on or off

Claude Tag, Claude's presence in Slack, can reply to channel messages without being tagged. Three routes change that for a channel. All of them edit the same setting, **How Claude participates**, so a change made in one shows up in the other two.

## Route 1: ask in Slack

Post the request in the channel. To stop unprompted replies:

```text
@Claude only respond in this channel when someone @-mentions you
```

To allow them:

```text
@Claude respond to messages here even when nobody mentions you
```

Claude confirms the change. It declines if an Owner or a Claude Tag admin has set **Channel member edits** to **Block**.

## Route 2: the Configure page

1. Find any Claude reply in the channel and open the **Configure** link in its footer.
2. Switch the **Respond automatically** toggle.
3. Click **Save**.

## Route 3: admin settings (Owners and Claude Tag admins)

1. Go to **Organization settings > Claude Tag**.
2. Select the channel on the **Channels** tab.
3. Switch **Respond automatically** on the channel's **General** tab.

## Scope and limits

The change applies to one channel. No workspace-wide or organization-wide version exists, so mention-only behavior across many channels means selecting **Only when @-mentioned** in each. DMs are not covered. If only one thread is noisy, ask Claude in that thread instead.

Routes 2 and 3 show "@-mention Claude in this channel to activate" in place of the options until Claude has joined the channel. The same line appears in a channel shared across workspaces that all belong to your Claude organization, where Claude runs with the organization's default settings only.